**I built a variance analysis skill in my regular Cowork session. Will it be missing once I switch into our finance project? I figured projects were walled off from skills.**

It will be there. Skills in Claude Cowork, the reusable playbooks that teach Claude how to do a specific kind of work, behave the same way in any conversation, and that includes conversations inside a project. Your variance analysis skill shows up whenever variance analysis is the task. It makes no difference whether you're working in your default Cowork session or inside that specific finance project.